Long, vague review comments frustrate a senior backend engineer who maintains a billing service. She often reads three paragraphs and still can't tell what breaks, when it breaks, or what to change. She wonders whether an automated reviewer would add to that pile.

Anthropic makes two claims about the findings in the generally available version of Code Review, which is offered to Claude Team and Enterprise organizations. First, it says Code Review finds more of the bugs that matter. Second, it says the findings are clear and concise. By Anthropic's description, a finding states three things in a few sentences: the problem, what triggers it, and the fix. Those match the questions she asks of any comment. Anthropic lists this improvement, under the label "Better findings," among the changes that came when Code Review left research preview.